**Sorting Compliance API data by how long it lasts**

*I'm sketching our Claude Compliance API integration and assumed everything expires on the same clock as the activity log. Wrong?*

Yes, that's wrong. Six separate horizons decide what you can retrieve later:

- **Activity Feed records:** 6 years.
- **Chat, file, and project content:** your organization's claude.ai retention policy, unless a user deletes it sooner.
- **Local session transcripts** (sessions on users' machines): 6 years by default. A finite custom conversation retention period overrides that, and organizations with HIPAA readiness enabled get 30 days.
- **Remote session transcripts** (cloud sessions other than Claude Tag): no default period.
- **Claude Tag session transcripts:** no default period; they are deleted with their channel or Slack workspace.
- **Content hard-deleted through the API:** not retained, and the deletion is permanent.